**"No longer available" versus "unavailable at the moment"**

A missing scan result for a plugin version can be gone or only out of reach for now, and the Plugins API reports the two differently on an `errored` scan. A result that is no longer available, or a scan that did not finish, needs a new scan and has `reason` `scan_did_not_finish`. A result unavailable at the moment, or a scan that could not run, must be checked before you do anything else and has `reason` `scan_unavailable`.